**The browser where `patchJsMedia: true` helps audio**

Enabling `patchJsMedia: true` is the Zoom plugin troubleshooting guide's remedy for some audio issues that the Zoom Video SDK has in one particular browser. That same browser cannot share a screen unless the Mac runs macOS 15+, which is why the guide sends users to Chrome or Firefox otherwise. It also lacks virtual background support, with blur unavailable as well. The browser with these three limitations is Safari.